No error appeared, the connection simply closed, and a newspaper's archive tool published a photo index with half the captions missing. Its code assumed that a finished connection meant a finished job.

A Claude Managed Agents event stream (server-sent events, or SSE) can fail, or end with no error, before the turn is over. The reliable signal is a status event. A TypeScript client reopens `client.beta.sessions.events.stream(session.id)` until it reads one that ends the turn, checked inside the `for await` loop:

```typescript
const turnOver =
  event.type === "session.status_terminated" ||
  (event.type === "session.status_idle" &&
    event.stop_reason.type !== "requires_action");
```

An idle event with `requires_action` does not count, because the session is waiting on the client. A stream delivers only events that occur after it opens, and the session's events can also be read with `client.beta.sessions.events.list(session.id)`.